**Handling refusals on Microsoft Foundry**

*Planning a Claude deployment on Microsoft Foundry. I want refused prompts retried on a second model. What are my options?*

You have two: client-side fallback, or a retry that you write yourself. Server-side fallback, the beta feature in which the API performs the retry and returns one response, isn't offered on Microsoft Foundry. A request there that includes the `fallbacks` field fails with a 400 `invalid_request_error`:

```text
The `fallbacks` parameter is not supported for Azure AI Foundry requests.
```

Leave the field out of anything you send to Microsoft Foundry. The platforms that do support server-side fallback, both in beta, are the Claude API and Claude Models on Google Cloud (Anthropic managed), so code copied from an integration on either one needs `fallbacks` removed.